**Q: We already run mutual TLS between our services. I assumed the MCP client credentials proposal covered mTLS too. Does it?**

It does not. SEP-1046, the Model Context Protocol (MCP) proposal created on 2025-07-23, named mTLS explicitly as an option that was not included. Its version of the OAuth client credentials flow had exactly two choices: JWT Assertions as per RFC 7523 (RECOMMENDED) and client secrets via HTTP Basic authentication (allowed). Anything beyond those two fell outside the defined flow, a limit the proposal set on purpose to maximize interoperability and keep SDK complexity low. SEP-1046 is Final and does not reflect later protocol changes, so consult the current MCP specification and changelog for authoritative requirements.